**The scope of Claude administration: access, permissions, spending, and data**

Managing Claude for a company or team comes down to four concerns: who can use the organization, what each member can do, what the organization spends, and what happens to its data. How each one is handled depends on whether the organization is a Claude Console organization, meant for building with the Claude API, or a Claude Enterprise organization, meant for using Claude apps such as claude.ai.

*Access.* Both kinds of organization have members. A cloud platform works differently: there, the cloud account's own access controls, such as identity and access management (IAM), determine who can use Claude.

*Permissions.* Roles express what a member can do. A Claude Console member holds a single organization role, admin or developer for example, and also a role in every workspace that the member can use. Workspaces are the subdivisions of a Console organization. A Claude Enterprise member holds one organization role, such as primary owner, organization owner, or user.

*Spending and use.* The Claude Console reports consumption on its Usage page at platform.claude.com/spending/api-usage and spending on its Cost page at platform.claude.com/spending/cost. For Claude Enterprise, the Analytics dashboard at claude.ai/analytics shows how people use Claude.

*Data.* Two separate ideas apply to a Claude Console organization's data. Data residency is about place: it sets where inference runs and where data is stored. Data retention is about time: it covers how long Anthropic keeps data, and zero data retention belongs under that heading.